# Comparison: floor-view hazards and the rules that answer them

The daily-production-report skill in Anthropic's Claude for Manufacturing plugin draws a floor view: the plant's machines on a schematic, each showing its OEE (overall equipment effectiveness). To do so it matches labels on a drawing to assets, the machines recorded in the plant's data. The table pairs four hazards with the skill's instruction for each.

| Hazard | What the skill prescribes |
|---|---|
| A machine displays another machine's OEE, because a label was matched by guess or a small label was misread. | When a label could be either of two assets, Claude proposes neither and asks the user which one it is. |
| A down machine is coloured green because its average for the day was fine. | A machine that is down at present is always poor, regardless of the day's OEE. It is printed as "down since" its start time and never with a duration of zero. |
| A machine is missed on a busy drawing and nobody notices. | Claude states the machine count first. |
| The drawing and the data disagree about which machines exist. | A drawn machine with no matching asset and an asset with no drawn machine are both listed under the schematic, and neither is dropped. |

Busy drawings bring further instructions beyond the count. Claude is to give one table per area, take approval a zone at a time once the drawing passes about 12 machines, and keep to one floor per layout. Density follows the Dense floors rules, which go by confirmed machines drawn: Full mode up to 24, Compact from 25 to 60, and By area above 60. Those cutoffs are starting values, to be tuned against real plants.